Do you need to announce "this is a Python project" before asking Claude for Claude API help? No. A `requirements.txt` file already points to Python, in the same way that `tsconfig.json` points to TypeScript and `go.mod` to Go, and the appropriate docs are loaded from that evidence. If the codebase mixes languages, expect a question from Claude about which language is relevant. This automatic detection is a feature of the `claude-api` Agent Skill.